**Questions and answers: tokens and jobs in an MCP tunnel with programmatic access**

These answers apply to MCP tunnels on Claude Platform (research preview) installed with Anthropic's Helm chart in programmatic access mode, where a setup component authenticates to the Tunnels API with Workload Identity Federation.

*Which token does the setup component present?* Unless told otherwise, it uses a Kubernetes ServiceAccount token projected by the chart.

*Can Vault, SPIFFE or a cloud-SDK sidecar supply the token instead?* Yes. Mount that provider's OIDC token using `setup.extraVolumes` together with `setup.extraVolumeMounts`, and set `api.wif.tokenFile` to the mount path. The chart passes the path along as `ANTHROPIC_IDENTITY_TOKEN_FILE`, and the component loads the token from it.

*Does certificate renewal call Anthropic's API?* It does not. The renewal job signs the new server certificate locally with the CA kept in the Secret. The only permission it requires is the Kubernetes RBAC that the chart already grants.

*When does renewal happen?* A CronJob, named from the Helm `fullname` with the suffix `-cert-renew`, runs `setup renew-cert` once a day. `serverCert.cronSchedule` sets the time and defaults to `0 0 * * *` UTC. The run is a no-op until the remaining validity falls within `serverCert.renewBefore`, whose default is 30 days.

*Must the Deployment restart after a renewal?* No restart is needed, since the proxy hot-reloads the certificate from the mounted Secret.

*Is monitoring still necessary?* Yes. The chart automates the renewal, but tracking the expiry date and verifying that the renewal finished remain the operator's duties.